Kenji packages data-cleaning instructions for agents, with a dozen helper scripts marked as executable and one symlink. He hopes that an MCP (Model Context Protocol) client can pull the whole folder in one request with those file properties intact. What he describes is archive distribution, which an earlier revision of SEP-2640, the MCP Skills Extension (created 2026-04-23), contained. It offered two things: a host could fetch a multi-file skill in a single `resources/read` instead of one read per file, and the archive could carry UNIX file metadata, namely executable bits and symlinks, that individually served resources cannot represent. The Core Maintainers removed the feature during review, and it is not part of the extension. Kenji should plan for one `resources/read` per file and should not depend on executable bits or symlinks reaching the host.